**Validation error: `takes a source the scan can read`**

When `claude plugin validate` rejects a Claude Code mod with `takes a source the scan can read`, check how the mod's reactive state values are defined. The failure occurs when the result of an `atom` call, the helper that names a `$.state` value, is declared with `let`; changing it to `const` meets the rule. The validator reads the JavaScript source, which is also why the `plugin` and `key` passed to `atom` must be literal strings.

```javascript
// Fails validation
let count = atom({ plugin: 'hello-tabs', key: 'count' }, 0)
```

```javascript
// Meets the rule
const count = atom({ plugin: 'hello-tabs', key: 'count' }, 0)
```